**Decision guide: which Claude Enterprise billing rules apply to you?**

Claude Enterprise billing is not the same for every organization. Two things determine it: the seat type in use (the current single Enterprise seat or a legacy type) and whether the plan is self-serve or sales-assisted. Work through these questions in order.

**1. Is this a new Enterprise plan?**
If so, it uses the single Enterprise seat. New contracts can no longer include Chat-only seats or Standard/Premium seats.

**2. Do you see "Chat" and "Chat + Claude Code" seat types?**
Look in Organization settings > Organization and access. An organization provisioned before the transition to the single Enterprise seat may show these two types there, which means the legacy Chat and Chat + Claude Code billing rules apply.

**3. Does your plan have Standard and Premium seats?**
That is a seat-based plan, the other legacy type, and it has its own billing rules. Both legacy types transition to the single Enterprise seat at their next renewal, so check the current model before that date.

**4. Did you buy through AWS Marketplace?**
Then expect billing that works like a sales-assisted plan. You are billed monthly in arrears for what the organization consumed, you do not purchase credits upfront, and you pay through AWS.

**5. Otherwise, is the plan self-serve or sales-assisted?**
Self-serve plans buy usage ahead of time as credits. Sales-assisted plans receive a monthly invoice after the usage has happened.

If you cannot tell which plan type you have, ask the person who set up your Enterprise account, or contact your Anthropic account manager.